The Claude Community Ambassadors program is run by Anthropic for people who want to build and lead the Claude community in their own city. An Ambassador, meaning a member of the program, hosts local events, brings builders together and partners with Anthropic to shape the future of Claude. Anthropic says the program gives members everything they need to create a thriving community of builders where they live.